One Monday, a general practice accountant faces three unrelated queries: a café owner unsure about VAT, a family asking about an estate, and a software start-up hoping to claim for development work. Does she need a separate reference for each?

According to its Claude marketplace listing, Revax, an AI tax research assistant for accountants and professional tax advisers, accepts any tax, accounting-compliance, or HMRC-related question. The listing names these topics:

- VAT
- income tax
- corporation tax
- CGT
- IHT
- payroll and NIC
- stamp duty
- R&D relief
- self-assessment
- tax procedure

Her three queries map to VAT, IHT and R&D relief, so by Revax's account all of them can go to the same assistant. With Revax added to Claude, she asks each as a question, and Revax says the reply is a fully researched, cited answer.